**Five mistaken beliefs about the Claude button**

The Claude button starts sign-in with Claude or Linked billing in Claude Platform OAuth. The service is in beta as prerelease software, its behavior can change, and it might not be suitable for production use.

**"We can recolor it to match our theme."** Two choices are open: light or dark, and the size. The colors and the font are fixed.

**"A bigger logo beside the same words is fine."** The logo comes before the words, and its size compared with them must not change. A larger logo comes only from enlarging the whole button.

**"To resize, replace `0.875rem` everywhere."** The value appears in two declarations:

```css
font: 500 0.875rem/1.4286 ui-sans-serif, system-ui, -apple-system, "Segoe UI",
  Roboto, "Helvetica Neue", Arial, sans-serif;
font-size: 0.875rem;
```

Edit the `font-size` line and leave the size in the `font` line alone. Every size then follows the font size, apart from the border and the focus outline.

**"Once the CSS is pasted in, the design is guaranteed."** The site's own style sheet can still win. A rule written for `.nav a`, for example, can override the button's styles so that it no longer matches the specified colors and sizes. The remedy lies in the site's rule, which should be written to skip elements that carry the `claude-button` class.

**"A desktop app has no HTML, so the design rules don't reach it."** A mobile or desktop button built without HTML uses `claude-logo.svg` for the logo and takes the same colors and sizes as the web button, scaled together when resized. It also hides the logo from screen readers, as the web markup does, because the words already name the button.